**Q: Estimating S3 storage after we leave Enterprise Frontier Safeguards. Does everything in the bucket age out on its own?**

Not all of it, so count the two kinds of data separately. When you stop using a customer-owned Amazon S3 bucket with Enterprise Frontier Safeguards (EFS, in beta), the Transcripts and Safety Cases already in it stay until your bucket's lifecycle rules expire them. Sealed Safety Data behaves differently: after you remove Anthropic's access, it stays in the bucket until you delete it. Timing matters as well. Keep the bucket, and Anthropic's access to it, until everything in it is past the retention period and the bucket is no longer listed under **Storage destinations** in the Claude Console.